A shared spreadsheet with a "who's editing now" column is how three partners at a food-truck collective avoid clobbering each other's changes to their menu-writing assistant. People forget to fill it in, and edits go missing.

The assistant is an agent in Claude Managed Agents (beta), and the update request can perform this check itself. Each agent carries a version number. A caller includes the version they last read in the `version` field, spelled `Version` in the C# and Go SDKs, and the update goes through only if the agent is still at that version. When a partner has changed the agent in the meantime, the request comes back with a 409 error instead of overwriting that work.

The field is optional, and leaving it out skips the check. Any value that is supplied has to be 1 or higher.